Facilitators of the StockPilot workshop learn which approaches attendees chose by looking at the pull requests those attendees open. Feedback on the workshop arrives the same way, because the description of each pull request also serves as the feedback form. This double role is stated in `submit-solution`, the skill in the anthropics/cwc-workshops GitHub repository that guides attendees through submitting their decomposed inventory-management agent.